Half of Tomasz's product team works from the office and half from home. Every week he chases status reports by hand in Microsoft Teams, and each quarter he assembles a questionnaire on how developers are feeling. He wonders whether one tool could take over both chores.

According to its listing in the Claude marketplace, Geekbot is an assistant for Slack and Microsoft Teams that helps remote and hybrid teams automate this kind of work. The listing names standups, daily updates, team check-ins and status reports, plus any kind of polls or surveys. Its examples of surveys are employee feedback, developer pulse and leadership trust. Tomasz's weekly reports fall under status reports, and his quarterly questionnaire matches the developer pulse example. If he wants to work with Geekbot through Claude, the listing states that a Geekbot paid plan is required.